**Q: New to this. What do I run, in order, to get the claude-quickstarts docker-memory demo going by hand?**

Work from `managed-agents/self-hosted-sandboxes/docker-memory`. The one-time setup begins with two commands:

```sh
ant apply .
cp .env.example .env
```

`ant apply .` creates the memory store, the self-hosted environment and the agent, and records their IDs in `claude-lock.json`. Next, mint a key for that environment in the Console: open Environments, choose the environment, then Keys. Set that key as `ANTHROPIC_ENVIRONMENT_KEY` in `.env`. That finishes the setup. On the sandbox side, run:

```sh
./start.sh
```

The script builds the image and then polls the environment for sessions, so leave it running.